**Paying for reasoning I never enabled?**

*Our code has no `thinking` parameter anywhere, so as far as I know thinking is off. After migrating to Claude Sonnet 5 on the Claude API, output spend rose. How could thinking be the cause?*

Your assumption held on a model where thinking is off by default, but Claude 5 and later models, including Claude Sonnet 5, think by default. Thinking is billed as output, so code carried over unchanged now pays for it.

To bring costs down, lower effort. Measure the result by comparing this usage field before and after:

```text
usage.output_tokens_details.thinking_tokens
```

It shows the share of output tokens that went to thinking, which the visible text won't reveal, because the response shows only a summary or nothing.